"Handed off" is the part of the inbox-manager digest, in Anthropic's Small Business plugin, that covers emails passed to another skill. Each handoff takes one line, which names the receiving skill and says what happens next: where the item now sits and what the owner says to pick it up. The format's example line reads:

```
→ ap-processor — bill staged there; say 'process my bills' to review
```

The skill justifies the rule by saying, "A handoff line the owner can't act on is a dead end."